**Export in the Claude Desktop on 3P configuration window**

**Export** turns a gateway configuration in Claude Desktop on third-party (3P) into a file for mobile device management (MDM) deployment. On macOS the result is a `.mobileconfig` file, and on Windows it is a `.reg` file. It is the final step of connecting to a self-hosted LLM gateway: the administrator builds and tests the configuration on one device first, then reopens the configuration window and exports it for the fleet.